An application built on the Claude API may need answers that depend on current information, such as a question about something recently published online. Since May 7, 2025, the API has offered a way for Claude to access up-to-date information from the web. Anthropic released that capability as a tool, and its name is the web search tool.